# Onboarding Note: What Happens After You Merge an Agent File

Welcome to the team. Our Claude API agents, skills and deployments are files in this repository, and `ant apply` (`ant` CLI 1.30.0 or later) syncs them to the API. Here is what follows a merge.

A push to `main` starts `.github/workflows/ant-apply.yml` on `ubuntu-latest`. Its five steps check out `main`, install `ant` 2.24.0, fetch a GitHub OIDC token, apply, and commit `claude-lock.json`, the lockfile that stores each resource's ID. This workflow prints no plan on pull requests.

You will see these lines in it:

```yaml
on:
  push:
    branches: [main]
    paths-ignore: [claude-lock.json]

jobs:
  apply:
    concurrency: ant-apply
    permissions:
      id-token: write
      contents: write
    steps:
      - uses: actions/checkout@v5
        with:
          ref: main
```

If a colleague merges right before you, your run queues because of `concurrency: ant-apply`. When it starts, `ref: main` gives it the branch tip, including the lockfile commit from the earlier run. We need this because the CLI blocks a second run only when the same user starts both on the same machine with the same lockfile.

Your new file gets created because the command is `ant apply --yes .`, with the project directory named. Please leave the dot in place. Without a path, `ant apply --yes` handles only files the lockfile already tracks and would pass over yours.

A bot commit may appear even when the job fails. The commit step carries `if: always()`, since an apply that breaks partway still records what it created, and `contents: write` allows the push. That commit touches `claude-lock.json`, which `paths-ignore` excludes from the trigger, so no further run begins.